Choosing how to configure thinking in a Claude API request starts with the model version. For an older model, the request enables thinking and gives it a number of tokens: `thinking: {type: "enabled", budget_tokens: N}`. For Claude Fable, Mythos 5/5.1/5.2, Opus 4.6+ or Sonnet 4.6+, the setting to use is adaptive thinking. In the Python SDK, that is passed as this keyword argument:

```python
thinking={"type": "adaptive"}
```

Claude Opus 5.6, for example, falls in the Opus 4.6+ group and takes the adaptive setting.